A routing workflow sends each user input to exactly one specialized pipeline, never to all of them. In a Claude API application, this means that a pipeline deals with the category of request it was built for and can be highly optimized for that use case. Every pipeline can have its own workflow, its own prompts or its own tools.